The CFO of a startup that holds crypto wants a position restated at $45,000 per unit as of the final second of 2024. TRES Finance calls this a reevaluation, an adjustment to the fair market value of inventory lots. The tres-cost-basis skill in the TRES Finance plugin for Claude Code uses `createReevaluation`, which takes a list of `ReevaluationObjectType` objects and returns `reevaluationIds`. Setting `isImpairment: false` makes a standard mark-to-market reevaluation, and `isImpairment: true` makes an impairment write-down. Claude must confirm with the user before executing and mention that a manual ledger transaction is also created.

```graphql
mutation CreateReevaluation($reevaluations: [ReevaluationObjectType]!) {
  createReevaluation(reevaluations: $reevaluations) {
    reevaluationIds
  }
}
```

```json
{
  "reevaluations": [
    {
      "unitPrice": "45000.00",
      "timestamp": "2024-12-31T23:59:59Z",
      "assetClassId": 1,
      "currency": "USD",
      "isImpairment": false
    }
  ]
}
```